In a hiking trail conditions app, one teammate wrote the address check and another wrote the page loader. For a bare name like `example.com`, the check assumes `https://` while the loader guesses differently.

Both pieces sit in the browser toolset, which is in beta in Anthropic's Python and TypeScript SDKs. Claude can leave out the scheme, and the driver's `navigate` receives the URL as Claude wrote it. Anthropic's example URL policy, which isn't production grade, prepends `https://` before reading the host. The driver should add the scheme with the same test, so the browser opens the URL that the policy checked. A shared Python helper does it:

```python
import re

SCHEME_PREFIX = re.compile(r"[a-z][a-z0-9+.-]*:", re.IGNORECASE)


def with_scheme(url: str) -> str:
    return url if SCHEME_PREFIX.match(url) else f"https://{url}"
```

In `navigate`, handle `"back"`, `"forward"`, and `"reload"` separately, since they aren't URLs.